At home on his subscription, Kenji enjoys quicker replies from Claude Code. At work, where Claude Code connects through Amazon Bedrock, the same command answers: "Fast mode is not available on this provider".

The message describes a provider limit. Fast mode, the `/fast` setting that speeds up supported models for a higher per-token price, needs a supported provider. It is available through the Anthropic Console API, on Claude subscription plans using usage credits, and on Google Cloud. Google Cloud has its own conditions, set separately for Agent Platform and for Claude Models on Google Cloud (Anthropic managed).

It is not available on Amazon Bedrock, Microsoft Foundry or Claude Platform on AWS, and `/fast` reports that same message on all three. Kenji's work sessions stay at standard speed unless his team uses one of the supported providers.